**Q: I run Claude Code on a 1M model, mostly through `-p` scripts. Did the point where it auto-compacts move?**

It did. On December 1, 2026, Claude Code 2.1.334 changed auto-compact's per-model auto setting to near 400K on most current 1M models, and that covered `-p` and SDK runs too. At release the change was still rolling out, although it was already on for people using third-party providers or running with telemetry off. It applied to most current 1M models, so don't assume that every one of them is included. The `/autocompact` command sets the size of the window. The same release added an Auto-compact window row to `/config`, where you can see and change the size that `/autocompact` sets.